An analyst on Windows tries to open Claude Code in the terminal panel inside VS Code, and nothing launches. This message appears:

```text
Could not locate the Claude CLI on PATH. You can install it or add it to your system PATH (not only your PowerShell profile), then restart your editor.
```

The Claude Code VS Code extension shows this error when several conditions meet: the computer runs Windows, Claude Code is being opened in the integrated terminal, that terminal's shell is PowerShell, and the extension can't find the installed `claude` executable on PATH. Until it finds the installed `claude` on PATH, the extension refuses to launch Claude Code. The analyst's first step is to run `where.exe claude` in a new PowerShell window outside VS Code.